**Mobile app restriction: notification and voice limitations**

The Mobile app restriction setting (Team and Enterprise plans) currently leaves some notification and voice activity running. Push notifications may still arrive, including short previews of Claude's responses and iOS Live Activities. Voice calls already open continue until they end, for up to about an hour. In Claude Duet's mobile apps, dictation, read aloud, and new voice calls may still work. In Claude for iOS and Claude for Android, dictation and read aloud may occasionally work.